**My guess is that when a legal word like "answer" shows up in a clinic letter, the client-letter skill explains it to the client. Is that how it works?**

Yes. The client-letter skill in Anthropic's claude-for-legal legal-clinic plugin instructs Claude that if one of its templates includes a legal term the client might not know, the term should be explained the first time it appears. The skill's own example is: "We filed your 'answer' — that's the document that tells the court your side of the story." The term stays in the letter, and a short everyday definition follows it. This rule is part of the skill's plain-language check, which also calls for short sentences and no jargon.